An analytics engineer has been asked to review a plugin that the marketing team wants. His question is whether it only reads numbers or also exposes ways to create things, upload things and act on accounts.

The Claude marketplace page for the Windsor.ai plugin lists its tools, the named operations that it makes available to Claude. Those whose names refer to data, fields, actions, files and connectors are:

```
get_data
get_fields
get_options
get_custom_fields
create_custom_field
list_actions
execute_action
upload_files
get_connectors
get_connector_authorization_url
get_connector_connect_info
```

Three names here begin with neither `get_` nor `list_`: `create_custom_field`, `execute_action` and `upload_files`. That fits the listing's description of a plugin that reports on data and also changes campaigns, posts and listings. For his review, the listing adds that Claude asks the user to confirm each change before it runs.